**`strict: true` on a tool called from code?**

*All my tool definitions use `strict: true`. I figured I could just enable programmatic calling on them and keep everything else the same. Right?*

No, that combination isn't supported. On the Claude API, `strict: true` on a tool belongs to structured outputs, and tools with that setting are not supported with programmatic tool calling. Programmatic tool calling is the feature in which Claude writes code that invokes your tools inside a code execution container, using tool version `code_execution_20260120` or later. For any tool you want Claude to call from code, by listing a code execution version in its `allowed_callers`, leave `strict: true` out of the definition.